A support lead at a furniture retailer keeps her order records in a cloud database, and she already uses Claude for much of her daily work. She wonders whether she can look after the database and its records from the same conversation instead of switching to another console. The Claude marketplace lists a plugin for this called MongoDB Atlas. Its listing describes it in one line: "Manage MongoDB Atlas resources and read & write cluster data." The plugin therefore covers two jobs, which are managing Atlas resources and working with the data held in a cluster, and both happen directly through Claude. To get it, she opens the MongoDB Atlas listing in the marketplace and selects "Add to Claude."